**Built-in tools on Amazon Bedrock**

Amazon Bedrock changes where the built-in tools of a Claude Managed Agents (beta) agent execute. They run in one of two places: your own AWS account or your own machine. AWS operates the Managed Agents service on this platform, and AWS's documentation is what you follow to set up where the tools run.